**Q: How do I list local sessions with the Claude Compliance API? And is the list limited to a single organization?**

Send a GET request to the local sessions path in the Sessions group of the Claude Compliance API:

```
GET /v1/compliance/apps/sessions/local
```

The scope is set by your API key. The endpoint lists local sessions across the organizations that the key may read, so a key that can read several organizations gets a list spanning them. This path is for local sessions; remote sessions are listed separately with `GET /v1/compliance/apps/sessions/remote`.